**Claude Code stopped because it never signaled readiness**

A slow plugin, MCP server, hook, disk, or network connection can hold up Claude Code while it starts. The VS Code extension and Agent SDK applications wait only a limited time for the process they launched to report that it is ready. If that report doesn't arrive in time, the launcher ends the process. With a limit of 60000 milliseconds, the resulting error reads `Subprocess initialization did not complete within 60000ms`.